The webinar "Tokenomics on AWS: Control and optimize your Claude spend," scheduled by Anthropic and AWS for October 21, 2026, starts from a claim in Anthropic's description of it: "The price per token is only part of what you pay to run Claude on AWS." The description says the remainder depends on setup and names three factors that shape the final bill, namely default models, admin controls and the way agents are built. It adds that the customer controls every one of them.